**No drift analysis until the holdings are checked**

Drift analysis cannot begin, and Claude cannot end its turn, while the check on holdings data remains unfinished. Normally a subagent does the checking, dispatched with `run_in_background: false` so that its result arrives inside the same turn, and handed the holdings, the reported portfolio or household value and any IPS (investment policy statement) or model sleeve structure on file. Three situations make Claude run the seven checks by hand: an error, a refusal because the concurrent-subagent limit is reached, or no reply by turn's end. The subagent is `claude-for-financial-advisors:holdings-sanity`, used by the portfolio-rebalance-review skill in Anthropic's Claude for Financial Advisors.